**If a plugin from anthropics/knowledge-work-plugins follows a by-the-book process that my team doesn't use, is editing the skill instructions the right fix?**

Yes. Anthropic's README for that repository calls this adjusting workflows: you modify the plugin's skill instructions "to match how your team actually does things, not how a textbook says to." Skills are the part of a plugin that encodes domain expertise, best practices and step-by-step workflows, and Claude uses them automatically when relevant. They sit in the plugin's `skills/` directory. Plugin components are plain markdown and JSON files, so changing a workflow requires no code or build step.